Before a user of a newsroom research assistant types a word, its tool definitions have already taken 24k tokens. Editors keep asking for new integrations, and the developer has begun shortening descriptions by hand to make room.

The tool search tool on the Claude API's Messages API addresses this by letting Claude search the catalog and load only the tools that a request needs. Any one of these conditions is reason to adopt it:

- There are 10 or more tools.
- Tool definitions consume more than 10k tokens.
- Tool selection accuracy drops as tools are added.
- Multiple MCP servers are aggregated (200+ tools).
- The tool library grows over time.

The newsroom meets the second and fifth conditions. The developer adds the search tool and sets `defer_loading: true` on less-used tools:

```json
{
  "type": "tool_search_tool_regex_20251119",
  "name": "tool_search_tool_regex"
}
```

Tool search is not available in Managed Agents.